**Nested `group.type` on rate limit responses**

`group.type` is a `type` value inside a `group` object, and in Claude API version `2026-10-21` it takes the place of the top-level `group_type` in Admin API rate limit responses. It appears when listing organization rate limits, when listing workspace rate limits, and in the response to setting a workspace's rate limits. The rename covers responses only. The list endpoints keep their query parameter under the original name, `group_type`.